SEP-991 (created 2025-07-07), the Model Context Protocol (MCP) proposal for Client ID Metadata Documents, says servers SHOULD display additional warnings for localhost-only clients. The concern is localhost impersonation, in which an attacker presents a legitimate client's HTTPS metadata URL, binds to the same local port and intercepts the authorization code. Fully mitigating that risk is outside the proposal's scope. In a localhost redirect scenario, the approach has the same risks as Dynamic Client Registration (DCR). SEP-991 is a Final historical record, and the current MCP specification is authoritative.